**The agent I'm building has to check stock levels, and only our own application can do that lookup. Which part of Claude Managed Agents covers this?**

A custom tool. Claude Managed Agents, which is in beta under the `managed-agents-2026-04-01` header, supports user-defined tools alongside its built-in ones such as `bash` and `web_search`. A custom tool is meant for an operation that your application performs. You declare which operations are available and what each one returns, and Claude determines when to call them and how. For your case, you would define the stock lookup as a tool and have your code run it whenever Claude asks for it. The arrangement is analogous to user-defined client tools in the Messages API, so experience with those carries over.